The Anthropic webinar "Building Agents with Claude Opus 4.8: Live Demos with Letta and Browserbase" has three featured speakers. Charles Packer is the CEO and co-founder of Letta. Shrey Pandya is a growth engineer at Browserbase. Omeed Mariani, a member of Anthropic's technical staff, is listed under Applied AI at Anthropic. The session is available on demand.